**Stripped thinking on Claude Haiku 4.5: what's left of each assistant message?**

Whatever came with the thinking block remains. Claude Haiku 4.5 by default removes earlier thinking blocks (Claude's reasoning) when a new user text message arrives, as opposed to a tool result. Take two earlier assistant messages, one calling a tool and one giving an answer:

```text
As sent
Assistant: [thinking 1] [tool_use]
Assistant: [thinking 2] [text]

As processed
Assistant: [tool_use]
Assistant: [text]
```

The Claude API processes the first as a bare `tool_use` block and the second as plain text, as if neither had contained thinking. The user messages around them are omitted here for brevity. Claude Sonnet 4.5, Claude Opus 4.1, Claude Opus 4, and Claude Sonnet 4 do the same on platforms that still serve them.